**What has to be true of an AWS key before its ARN is returned**

An ARN is the one value that a platform needs back from a customer who creates an AWS KMS key for Enterprise Frontier Safeguards (EFS) on Claude Platform. The key behind that ARN differs from what the AWS customer-managed encryption key (CMEK) guide produces by default. It carries no restriction to specific workspaces. Its policy matches on the platform's organization UUID and the customer's user profile ID, through a replacement `StringEquals` block:

```json
"StringEquals": {
  "kms:EncryptionContext:anthropic:org_uuid": ["<ORGANIZATION_UUID>"],
  "kms:EncryptionContext:anthropic:user_profile_id": ["<USER_PROFILE_ID>"]
}
```